**Why is my Claude API input so large on turn one, before the agent has done anything? All I added was three MCP servers.**

Tool definitions are the likely cause. Every definition attached to a request counts as input on every turn, whether or not Claude calls that tool, and a few MCP servers add up to hundreds of definitions.

The fix is tool search with deferred loading. Mark the extra tools `defer_loading`, include tool search in the request, and their definitions load only when needed. Do not defer everything: keep your 3 to 5 most used tools loaded, so that Claude can call them directly without searching first.